**Reading one channel's timeline in Claude Tag**

Setting up a Slack channel or workspace in Claude Tag writes a pair of Activity Feed events, `ccr_agent_created` and `ccr_agent_slack_binding_created`. The pair appears even for a request to the beta, Enterprise-only Claude Tag API that ended in a channel setup error, because setup had already taken place. Later setting changes produce `ccr_agent_updated`, and removal produces `ccr_agent_deleted`. To line up all four kinds for a single channel or workspace, match on the agent ID found in `agent_id`.